Seeing `ant auth status` report the API key right after you set up federation is the expected result early in a migration, not a fault. The Anthropic SDK places `ANTHROPIC_API_KEY` higher in its credential precedence than the federation tiers, and the key is meant to stay set for now so Claude API calls continue without downtime. The job at this point is to verify that the federation rule matches the workload's token. This is how configuring Workload Identity Federation in parallel works.